The session's sandbox is the common workspace for all threads of a workflow run in Claude Managed Agents (beta), a run being one execution of a program that the agent wrote to run many agents. Since every thread works in it, every thread works with the same files, including those of a memory store that the session mounts. Conversation history isn't shared: each thread keeps its own.